The `reconciler` / Orchestrator tier is part of the three-tier isolation in Statement Auditor, Anthropic's managed-agent template in anthropics/financial-services for auditing LP (limited partner) statements. It does not touch untrusted documents, which in this template are the generated statements. Four tools are available to it: `Read`, `Grep`, `Glob` and `Agent`. It also uses one connector, `nav`, and its access through that connector is read-only.